Over several weeks, a city planner works with an agent on a traffic study. Opening a new session on Monday, she finds last week's conclusions recorded word for word, yet a sensor reading she cared about is nowhere in the notes.

The agent uses the Claude API's memory tool, structured note-taking in which it writes to persistent external storage so progress carries across sessions without occupying active context. Memory is lossless for whatever gets saved, which explains the intact conclusions. It is only as good as the agent's judgment about what to save, so an unsaved reading is not there to find.

Her developer can guide what gets written. The Claude Cookbook's March 20, 2026 demo did so in the task prompt: "Save a comparative summary to /memories so future sessions can build on it." A similar line naming key sensor readings suits this study. Saved notes can also go stale if facts change.